**Claude Tag: confirmation before adding a channel manager**

Claude Tag admin settings gained a confirmation step in Claude Code 2.1.295 (October 8, 2026). It appears before adding a channel manager moves that member to Custom roles. The confirmation matters because the move to Custom roles can remove other access that the member has, so the admin is asked before the change is made.